Military and Veteran Family Assistant, a Claude connector that gives Claude a reviewed list of programs for military and veteran families, is currently in pilot according to its marketplace listing. Its coverage has two parts: local resources for the Hampton Roads region of Virginia, and programs that work from anywhere.